**Any actual numbers behind the claim that Gmail label searches by ID fail?**

The Gmail inbox traps guide in Anthropic's Small Business plugin reports a side-by-side comparison, run through the Gmail connector on one inbox at the same moment. The query `label:Label_2`, which uses the ID of the "Leads" label, returned 0 threads. The query `label:Leads`, which uses the display name, returned 201 threads. The connector's `list_labels` tool showed that the label held 219 messages, so the label was real and populated. The guide concludes that the ID form simply matches nothing, and it notes that this failure comes with no error or warning.